Claude Code caches information about your account, and that cache can go stale or be missing details. Signing in again with `claude auth login` refreshes it. This is the remedy when you try to use Remote Control, to drive a session on your machine from a phone or browser, and Claude Code answers with "Unable to determine your organization for Remote Control eligibility".